Open, save-as-new, apply, untouched-check: this sequence in `reference/adapt-prior-model.md` is the mechanism by which the `rfq-to-quote` skill of Claude for Manufacturing adapts a prior part's model. A second skill in the plugin relies on it for CAD variant generation. There, every parameter set the engineer confirmed is applied to the existing model, and each application is followed by a check for an error-free regeneration. That skill is design-space-explore.